**Must an inference geography be configured on the agent first, or can a Claude Managed Agents session choose its own? And can it choose anything?**

A session can set its own. In Claude Managed Agents (beta), include `inference_geo` in the `model` object of an `agent_with_overrides` value, and that geography serves the session's model requests. This works even when the agent's model has no geo pin, and the agent itself stays unmodified.

The choice is limited by the workspace. At session creation, the value is validated against the workspace's `allowed_inference_geos`. Keep in mind that the `model` override replaces the agent's `model` object in full, so restate the model `id` with the pin, as in `{"id": "claude-opus-5-6", "inference_geo": "us"}`.